When only one kind of Claude rate limit group is of interest, the full list isn't needed. Every entry returned by the Admin API's Rate Limits API has a `group` object, and that object never lacks `id` or `type`. The `type` seen there, such as `model_group` or `batch`, comes from the same set of values as the filter that narrows the list to a single group type. That filter is the `group_type` query parameter.